An integration developer has a policy program that approves outgoing requests and adds a header to them. She notices that the header isn't set when the destination is an unencrypted web address, and she suspects a bug.

The behaviour is the default in `srt-proxy`, the standalone HTTP proxy of Anthropic's Sandbox Runtime (srt). Her policy program is the decider, the separate process that rules on every request the proxy would forward. Its allow verdicts can set headers on plain-HTTP requests only when the proxy was started with `--plaintext-header-set`. The flag is off by default so that a credential never travels in cleartext. If she adds it, the decider's headers can go out on plain HTTP, and that protection no longer applies:

```sh
srt-proxy --lifeline-fd 3 --listen-fd 4 --decider-fd 5 --ca-fd 6 \
  --plaintext-header-set
```